Supported models for building Claude Managed Agents in the Claude Console (beta on every model) number twenty. Their IDs are claude-fable-5-2, claude-mythos-5-2, claude-fable-5-1, claude-mythos-5-1, claude-fable-5, claude-mythos-5, claude-mythos-preview, claude-opus-5-6, claude-opus-5-5, claude-opus-5, claude-sonnet-5-6, claude-sonnet-5-5, claude-sonnet-5, claude-haiku-5-5, claude-haiku-4-5-20251001, claude-opus-4-8, claude-opus-4-7, claude-opus-4-6, claude-sonnet-4-6 and claude-opus-4-5-20251101. The developer picks one of them in the agent builder's model and system prompt field.